Step 7 of the `customer-inquiry-intake` skill in the Claude for Manufacturing plugin is titled "Fold in the answers, and handle the ones that never come". It covers taking in a customer's replies to open questions and surfacing inquiries as stale when no reply arrives. The skill says this step is not optional. Its stated reason is that silently aging out is "the single most common way an RFQ joins the unbid book", and it calls that book the number the skill exists to reduce. An RFQ is a request for quotation.